Cache pre-warming, which relies on a request with `max_tokens: 0`, is unavailable with extended thinking on Claude Platform. Extended thinking is the deprecated `"enabled"` thinking type with a `budget_tokens` budget, found on models such as Claude Opus 4.5 and Claude Haiku 4.5. A request that combines it with `max_tokens: 0` is rejected with a 400 error, so the prompt cache can't be warmed that way.